A developer maintains a proxy that several mobile apps use to reach the Claude API. To spare those apps an error, she added a handler: on a 400 about Claude's earlier reasoning, it removes the reasoning blocks and quietly tries again. The app teams never learn that it happened.

That 400 comes from preserved thinking, which checks that the conversation before a replayed `thinking` block is unchanged. The error signals an edit to the history, and the edit still has to be found after a retry succeeds.

A library, proxy or gateway should not hide this 400. If its code catches the error, strips thinking and retries on the caller's behalf, it should log that it did so. Her fix is to write a log entry each time the handler runs. The proxy should also return `input_transformations`, the response field reporting drops, to its callers.